`tunnel-client` is the part of the Claude Enterprise MCP tunnel stack that opens outbound connections to Anthropic, using a connect token, and stays connected. When a member uses the connector in claude.ai, Claude's encrypted request passes through `tunnel-client` to `mcp-proxy`. The proxy decrypts it, matches its hostname to a route, and forwards it to the Model Context Protocol (MCP) server that the route points to. The response travels back along the same path.